On Claude Platform on AWS, the Set Workspace Rate Limits endpoint, which sets or clears a workspace's rate-limit overrides, is reached at the host `aws-external-anthropic.$AWS_REGION.api.aws`. The curl call uses `--aws-sigv4` and `--user` with AWS credentials, and adds the `x-amz-security-token` and `anthropic-workspace-id` headers. The `limits` body is the same as on the Claude API.

```bash
curl https://aws-external-anthropic.$AWS_REGION.api.aws/v1/organizations/workspaces/$WORKSPACE_ID/rate_limits/$RATE_LIMIT_ID \
    -H 'Content-Type: application/json' \
    -H 'anthropic-version: 2026-10-21' \
    --aws-sigv4 "aws:amz:$AWS_REGION:aws-external-anthropic" \
    --user "$AWS_ACCESS_KEY_ID:$AWS_SECRET_ACCESS_KEY" \
    -H "x-amz-security-token: $AWS_SESSION_TOKEN" \
    -H "anthropic-workspace-id: $ANTHROPIC_AWS_WORKSPACE_ID" \
    -d '{
          "limits": [
            {
              "type": "fast_itpmca",
              "value": 0
            }
          ]
        }'
```